The morning after Elena, a platform administrator, rolled out a list of approved plugin catalogs for Claude Code, engineers reported that the plugins from their skills directories had disappeared.

Her new `strictKnownMarketplaces` allowlist caused it. Once that setting exists, skills-directory plugins stop loading unless the list includes a `skills-dir` entry. That entry isn't a real source to fetch from; it has no fields and simply permits those plugins.

```json
{
  "strictKnownMarketplaces": [
    { "source": "github", "repo": "acme-corp/plugins" },
    { "source": "skills-dir" }
  ]
}
```

One condition overrides the fix. If Elena locks any customization type with the `strictPluginOnlyCustomization` setting, skills-directory plugins stop loading in Claude Code whether or not the `skills-dir` entry is present. She should check for that setting if the plugins stay missing.